**I'm new to this. If I choose the quick draft in the K-12 lesson plan creation skill, what will be in it?**

Anthropic's k12-lesson-plan-creation skill lists six parts. The draft opens with one line giving the grade, topic and anchor standard, shown as its code plus a gist of ten words or fewer. A summary of at most 3 sentences follows, then one bullet per phase with its name, minutes and a line on what happens. After that come the actual tasks students will do, at a glance. The draft also states the prerequisite skills or key vocabulary the lesson assumes, so you can spot a mismatch with your class, and it includes the exit ticket. Phases, tasks, tiers and sections use the names the final plan will use.